The tightest token constraint on a Claude API client can be a workspace's per-minute token limit, for example once that limit has been exceeded. One set of response headers follows the most restrictive limit in effect, and it reports total remaining tokens (input plus output) where workspace limits don't apply. The set consists of `anthropic-ratelimit-tokens-limit` for the maximum, `anthropic-ratelimit-tokens-remaining` for the balance rounded to the nearest thousand, and `anthropic-ratelimit-tokens-reset` for the RFC 3339 time of full replenishment.